**Claude just made me a design using our company's design system, and it looks right, but I'm picky. How can I tell whether a given piece is one of our real components, and which one?**

Select that part of the design. Two things tell you when Claude used a component from your design system: the outline appears in a different color, and the Layers list displays the component's name. Claude can only use your team's real components if the design system includes them, and designs and prototypes are the kinds of work that can use them. Design systems, which teach Claude your brand, are in beta on Pro, Max, Ultra, Team and Enterprise plans and aren't available on the Free plan.